Claude can draw on a skills portfolio log, a spreadsheet recording a person's completed projects, skills and achievements, to show how one resume should change for different kinds of jobs. A prompt from Claude Academy's career planning use case reads: "Using my portfolio log, show me how to adapt my resume for PM, design, and research roles—what should I emphasize for each?" Claude explains how to tailor the materials for each role and what makes them effective.